**Decision guide: which part of the Bloodwork plugin fits a question**

Bloodwork is a Claude marketplace plugin for blood test results. According to its listing, it puts a person's results in Claude, shows every value against that person's lab range, tracks how each value moved over time, and gives the reference for any marker. Its two skills divide this work, and the questions below sort a request into one or the other.

**Is the question about the person's own blood tests?** If so, it belongs to bloodwork-own-results, which reads that person's results in Bloodwork. These requests fit it:

- A person wants to see one of their reports.
- Someone asks how a single marker has changed over time.
- The person asks which values the lab flagged high or low.

**Is the question about a test in general?** Then bloodwork-reference fits, since it looks tests up in the Bloodwork reference. These requests fit it:

- Someone asks what a marker measures.
- A person wants the published reference ranges for a marker.
- The question is which tests a panel contains.
- The person asks which tests are followed for a condition.

**Does the question have both parts?** A person might ask what their lab flagged high and also what that marker measures. The flag is part of their own results, which bloodwork-own-results reads. What the marker measures is reference material, which bloodwork-reference looks up.

Apart from the two skills, the plugin includes the Bloodwork connector, and the address it connects to is mcp.bloodwork.md.